Getting a written answer to a cross-asset question can start with a trader asking in plain language. Prices come in through market-data connectors, the calculations run in code with the pricing tools, and the result is written up for the trader, with Claude doing each of these steps. Anthropic sets out this workflow in its guide "The AI Investment Firm".